A chess-coaching platform defines its analysis agent in Java with Claude Managed Agents (beta), including an always-allow policy object. The old code created the policy by passing an enum member to a one-argument factory. On Java SDK v3, which uses Claude API version 2026-10-21, neither that factory nor the enum can be found.

The policy's only required field was its one-value `type`, and the builder now fills that in. A class with no required field left loses `of(type)`. Unions that include the class (types that hold one of several variants) lose the overload that took the enum, such as `ofAlwaysAllow(type)`. Build the object with an empty builder:

```java
BetaManagedAgentsAlwaysAllowPolicy.builder().build()
```

The developer should search for both patterns, direct `of(type)` calls on such classes and the enum-taking union overloads, since each one needs this replacement.